**Reference Sheet: Type and Palette for the Deal Flow Digest**

S&P Global's funding-digest skill, found in the partner-built plugins of the anthropics/financial-services repository, specifies exact sizes and hex colors for its one-slide summary of funding rounds. The palette is named "Monochrome Executive."

| Text element | Size | Style |
|---|---|---|
| Title | 28–32pt | Bold, white, on the near-black header bar |
| Stat numbers | 36–44pt | Bold, near-black |
| Stat labels | 10–12pt | Medium gray |
| Takeaway text | 12–14pt | Near-black, left-aligned |
| Table text | 9–11pt | Near-black, gray for secondary columns |
| Link text | 9–10pt | Muted blue |
| Footer | 8pt | Medium gray |

The color names in that table map to fixed values. Near-black is `1A1A1A`, used for the header bar and for primary text. Medium gray is `6B6B6B`, covering secondary text such as labels, captions, date stamps and the footer. The slide background is white, `FFFFFF`. Borders and dividers use light gray `D0D0D0`, while `F5F5F5` fills the stat cards and alternating table rows. Muted blue `2B5797` belongs to the Capital IQ deal links, and no other blue appears on the slide.

The largest type goes to the four stat cards in the top row, which are large-number callouts. They report Total Raised, # Rounds, Avg Pre-Money Valuation and Largest Round. When most pre-money valuations are undisclosed, a different metric takes that place, for example Median Round Size or # New Unicorns.

At the smallest size sits the footer line. Its template reads "Deal Flow Digest · [Period] · Sources: S&P Global Capital IQ · Generated [Date]", with the bracketed parts filled in for each digest.